The list of an acquired company's contracts can change after a deal closes, so the step that imports and classifies those contracts has to be repeatable without rebuilding the whole integration tracker. Anthropic's claude-for-legal corporate-legal plugin handles this by giving the step its own flag, distinct from `--init`:

```
/corporate-legal:integration-management --contracts [--deal [code]]
```

This command starts Mode 2, Contract Assignment, of the integration-management skill, and it can be run on its own or re-run after the list is revised.